**Q: Found a subject in our logs from a refused Claude Tag sign-in. OK to paste it straight into the trust policy?**

Not before you check it. A subject is the value in the identity token that identifies a Claude Tag agent. Before you add one to any federated agent access rule, confirm that it starts with your organization's **Subject prefix**:

```
wimse://identity.anthropic.com/org/<your organization ID>/agent/
```

Compare the whole prefix, including your own organization ID. If the subject fails this check, don't add it. The check applies to every kind of rule that lists agents, whether it's a trust policy, an attribute condition, an IAM grant, a VPC Service Controls rule, or a list kept by your gateway or authorization server.